# Questions and answers on running and extending the Research Desk

The Research Desk is a Claude Managed Agents workshop in Anthropic's anthropics/cwc-workshops repository. A head-of-research agent dispatches one filing analyst per ticker, and the results appear as scorecards.

**How many tickers suit a live demo?**
The presenter notes call three tickers the sweet spot for Act 5, at about 10 minutes of fan-out. Since the desk memory holds notes seeded beforehand, the audience also sees the head read memory first and dispatch only for what it doesn't know. In Act 3, the notes suggest analyzing an unseeded ticker such as MU or AVGO while touring the seeded session.

**What helps when a large sweep hits rate limits?**
Lower `DESK_CONCURRENCY`, whose default is 4, and run fewer tickers live. The full watchlist is meant as the take-home version.

**Why would one ticker have no row in the table?**
That analyst's session produced no valid `scorecard.json`. The failure appears on the dispatch card, and the session link shows what the analyst did.

**Why might the first hello get no reaction?**
TODOs 1–2 are the cause: the message event isn't being sent or the stream isn't connected. The TODO error appears in the dev-server log, and `npm run dev` needs a restart once the stubs are filled.

**Where can the desk go after the workshop?**
Four directions are suggested. Outcomes can use file-based rubrics for richer grading, such as grading the memo against a checklist the PM maintains. The head can gain more tools, or MCP servers with vault credentials for internal data. Self-hosted environments apply if filings analysis must run inside one's own network, and webhooks can replace the in-process watcher for production-grade dispatch handling.